**Hi all! Our inference workers already call Claude's Messages API. Now that we're adding user profile IDs to those calls, do the workers need upgraded permissions?**

Their current credentials are enough, provided they come from the right organization. Sending a user profile ID (the `uprof_` value that identifies an end customer) works with any credential that can call the Messages API, as long as it belongs to the organization that serves your end customers, where the user profiles are created.

The stricter requirements cover a different job. Creating and managing user profiles takes an access token for that organization with the `workspace:developer` scope and the developer role or higher. A worker that only attaches an existing ID to its requests doesn't need that token.